**Code review: header and Bedrock stream changes in an `anthropic` 0.x to 1.x Python upgrade**

The pull request moves a service to version 1.x of the `anthropic` Python SDK. It contains this header dictionary, where `tag` holds a `bytes` object:

```python
extra_headers = {
    "X-Job-Tag": tag,
    "X-Route": "batch",
    "x-route": "nightly",
}
```

**Comment 1, blocking.** `tag` is `bytes`, and 1.x raises an error on `bytes` header values. Convert it to a string with `tag.decode()`.

**Comment 2, needs the author's decision.** `X-Route` and `x-route` are the same header to 1.x. The later entry wins regardless of casing, so `batch` is lost and only `nightly` is sent. The same replacement rule reaches headers that the SDK sets itself. If the intent was to deliver both values, join them with a comma:

```python
extra_headers = {
    "X-Job-Tag": tag.decode(),
    "X-Route": "batch,nightly",
}
```

**Comment 3, cleanup.** The service also streams from Amazon Bedrock, and its event loop has a branch that discards `amazon-bedrock-invocationMetrics` frames. On 1.x the SDK skips Bedrock event types that it does not know and no longer yields them. That metrics frame is the only known case, so the branch never runs now and can be deleted.

**Comment 4, question.** Does any other module read those invocation metrics? A consumer of them receives nothing on 1.x. If one exists, note the loss in the upgrade report. The SDK asks users in that position to open an issue.